**There are a dozen cost settings for the Claude API and I have one afternoon. Which goes first for a tool-using agent?**

Prompt caching. By default, every turn of an agentic task resends the whole growing conversation: the system prompt, the tool definitions, and every prior turn. Without caching, you pay for all of it again each time. In a 40-turn task the first turn is sent 40 times, the second 39 times, and so on, so task cost grows with roughly the square of the turn count. Caching doesn't stop the resending, but each resend costs a tenth as much or less. It also leaves output quality unchanged, and it was usually the largest lever in Anthropic's measurements.